**Undoing an edit to a draft prompt in Claude Code**

After an unwanted change to a draft in the Claude Code prompt, such as a deletion that removed too much, the last edit can be reversed. The input text returns to what it was, and the cursor goes back to its earlier position as well. Claude Code offers two key combinations for this undo of the last input edit: `Ctrl+_` and `Ctrl+Shift+-`.